A pipeline engineer at an animation studio, Mei, creates render machines with a terminal one-liner that uses a variable and a quoted label. She wants artists to trigger it from Claude Desktop and land in a Claude Code session on the new machine.

An `sshHostCommands` entry lets Desktop run a command that creates a machine and prints its host, but shell syntax such as pipes, variables, or quoted arguments doesn't belong in the `command` field. On macOS and Linux, Mei puts it in an executable script with a shebang (`#!`) line, where `acme-dev` and its options stand for her tool:

```sh
#!/bin/sh
acme-dev create --owner "$USER" --label "render farm"
```

She then sets `command` to the script's absolute path:

```json
"command": "/opt/studio/new-box.sh"
```

For Windows artists, the same logic goes in a `.cmd` or `.bat` file, which Desktop runs through `cmd.exe`.